By the end of a long Claude conversation, a sales coordinator at a solar installation company has gathered a useful set of contacts. Her colleagues work out of HubSpot, and the names are of little use to them while they sit in her chat.

When those contacts came from Lusha, the Lusha plugin's `save-or-export` component moves them out of the conversation. Lusha's listing in the Claude marketplace describes two destinations. The component can save Lusha contacts or companies from the conversation to a Lusha Workspace table, or it can export them to the user's CRM, the customer relationship management system where a team tracks its accounts. The listing names Salesforce, HubSpot and other supported CRMs. Because HubSpot is among those named, the coordinator can ask Claude to export the contacts there.